Chatting with a language model such as Claude in ordinary sentences typically reveals nothing about how the text is divided up for the model. A developer who starts examining exactly what goes into the model and exactly what comes out is in a different position, since the division now matters. The pieces in question are tokens, the model's smallest individual units, which are typically hidden during "text"-level interaction.